**Q: Claude Code installed but won't launch: `Illegal instruction`. A teammate on a Mac gets `Abort trap`. Same problem?**

They point to different causes, though both concern the binary, the compiled Claude Code executable. `Illegal instruction` indicates a mismatch in architecture or CPU instruction set. On macOS, `Abort trap` indicates binary incompatibility, and so do `dyld: Symbol not found` and `dyld: cannot load`.

Two more messages belong to this family. `Error loading shared library` means you have the wrong binary variant for your system. In WSL (Windows Subsystem for Linux), `cannot execute binary file: Exec format error` traces to a WSL1 native-binary regression.